**Shrinking a Claude API history without making a turn wait**

The goal is a shorter prompt with no pause for the user. New turns may arrive while a summary is being written, so the code must remember how many messages the summary covers and replace only those. In this Python sketch, `summarize` makes the beta `compact-2026-09-04` on-demand request, `pool` is a thread pool, and `COMPACT_AT` is the prompt size you chose. The swap happens only when the result is done and its stop reason is `"compaction"`. The technique is known as background compaction.

```python
if not pending and prompt_tokens > COMPACT_AT:
    held = len(history)
    pending = pool.submit(summarize, system, list(history))

# at the start of a later turn
if pending and pending.done():
    summary, pending = pending.result(), None
    if summary.stop_reason == "compaction":
        history[:held] = [{"role": "assistant", "content": summary.content}]
```